**I opened `kubernetes/chart/values.yaml` looking for server settings and can't find them. Wrong file?**

Yes. Self-hosted Claude Managed Agents on Kubernetes installs from two Helm charts in the release archive, and each has its own values file with comments that describe the settings:

- `kubernetes/server/chart/values.yaml` is for the server. The `cma-server` chart applies the database schema and runs two servers behind a Service, in the `cma-server` namespace.
- `kubernetes/chart/values.yaml` is for the sandboxes. The `cma-sandboxes` chart runs the dispatcher and the sandbox pods in the `cma` namespace.

The file you opened covers the sandboxes, so read the comments in the one under `kubernetes/server/` for server values.